**Code review: a draft `SKILL.md` for Claude Code**

```markdown
---
description: Helps with code. Written after our last planning meeting. Use for refactoring payment modules.
---
Here is some background on how the team works.
Run the tests.
Never edit files in the generated folder.
```

**The description is too broad.** If Claude uses this skill when it isn't wanted, make the description more specific. If the author wants manual invocation only, add `disable-model-invocation: true`.

**The key use case comes last.** Move "refactoring payment modules" to the front. In the skill listing that Claude Code loads into context, each skill's `description` and `when_to_use` text together is capped at 1,536 characters regardless of the listing's budget. The `skillListingMaxDescChars` setting changes that cap.

**"Run the tests" covers a single moment.** Claude Code adds a skill's content to the conversation at invocation and doesn't re-read the file on later turns. Word the line for the whole task: "Run the tests after every edit".

**The "never edit" rule must hold every time.** If Claude skips it, move it into a hook in a settings file or a plugin's `hooks/hooks.json`. Claude Code runs a hook when its event occurs, such as before a file edit, whether or not Claude is following the skill.

**Background sits above the instructions.** Swap them. Once a conversation is compacted, Claude Code can keep only the start of an invoked skill, so the most important instructions belong near the top. Invoking the skill again restores the full content.